# The Linux Transcription Bot in the Zoom Plugin for Claude

The partner-built Zoom plugin for Claude, kept in the GitHub repository anthropics/knowledge-work-plugins, contains a use-case guide titled "Transcription Bot (Linux)". Its subject is a production-ready bot, built on the Zoom Meeting SDK for Linux, that transcribes Zoom meetings automatically.

Such a bot enters the meeting as a visible participant. Once inside, it captures raw audio and streams that audio to a transcription service such as AssemblyAI or Whisper. The transcript can be produced in real time or after the meeting.

The architecture has four stages in sequence. A meeting starts. The Meeting SDK bot, running on Linux/Docker, picks it up. The bot emits a raw audio stream in PCM format at 32kHz, 16-bit. That stream goes to the transcription service, which the architecture names as AssemblyAI. Three numbered steps accompany this flow:

1. Get an OBF token, the token for joining external meetings, through the REST API.
2. Call `StartRawRecording`.
3. Store the transcript.

Three skills are listed as needed for the build, each covering a different part of the work:

| Skill | Role |
|---|---|
| meeting-sdk/linux | Primary skill, for the headless meeting bot |
| zoom-rest-api | Getting meeting details and OBF tokens |
| zoom-oauth | Generating the JWT token that authenticates the SDK |

The primary skill corresponds to the bot stage of the architecture, while the other two supply the tokens and meeting details that the bot relies on.